**Three layout checks before applying a skill with Terraform**

One folder, one location, one matching name: a skill published through the Anthropic Terraform provider has to satisfy all three. First, all files share a single top-level folder. Second, `SKILL.md` is at the root of that folder and no deeper. Third, the folder is named whatever the frontmatter `name` in `SKILL.md` says. For a skill whose frontmatter `name` is `release-notes`, the values below fit. These rules apply to the `path` argument of every `file` block in `anthropic_skill`.

```hcl
path = "release-notes/SKILL.md"     # first file block
path = "release-notes/template.md"  # second file block
```